**Did older entries vanish for members on unverified domains?**

A sign-out recorded before November 13, 2026 for a member on an unverified email domain was not deleted. That member's SSO sign-ins were also recorded no differently afterward. What stopped was the recording of new account-level activities, such as sign-outs and account deletions, unless the parent organization had verified the member's domain. All of this concerns the Activity Feed, a part of the Compliance API.